# Review: a draft MDM profile for Claude Desktop

These key and value pairs were proposed for an MDM (device management) profile in a third-party Claude Desktop deployment. The profile also sets `bootstrapUrl` to a `config.claude.com` URL and leaves `bootstrapEnabled` on. The network blocks `api.anthropic.com`.

```
updateViaUpdatesHost = false
releaseChannel = Stable
disableLocalConfigCache = true
coworkSessionRetentionDays = 90
```

**`updateViaUpdatesHost`: change to `true`.** With this bootstrap setup, the app already reads its update feed from `releases.claude.com` no matter what the key says. An older version does so only when the key is on, so enable it. The key (since 1.26832.0, default `false`) is what lets `api.anthropic.com` stay blocked. Confirm that `downloads.claude.ai` is open too, since the installer comes from there.

**`releaseChannel`: fix the case.** `Stable` is unreadable, and unreadable values are taken as `staggered`, the slower channel. The correct value is `stable`.

**`disableLocalConfigCache`: remove.** Only the Enterprise Admin Console can set this key (since 2.7032.0, default `false`). Claude Desktop ignores it in an MDM profile, in the local configuration file and in a bootstrap server's response. Set from the console, it limits what stays on disk between launches to the organization ID and restrictions, dropping the organization's name and anything allowed. An earlier copy is trimmed at the next launch that reaches the Admin Console. It also keeps the app's crash reporting from starting, while error stack traces and performance timings continue to leave the device unless `disableEssentialTelemetry` is on.

**`coworkSessionRetentionDays`: acceptable.** This is the name the task retention key has before version 19.28495.0. The current name is `taskSessionRetentionDays`, and later versions read either one.